An analyst finds that distinct connectors per user and distinct users per connector still look low for January 2027, after the December 14, 2026 change to how Cowork cloud sessions are counted. One possible cause is that the organization uses customer-managed encryption keys, and some other data-handling restrictions have the same effect on any date. The Anthropic account team can say whether one applies. The Claude Enterprise Analytics API fields affected are `distinct_connectors_used_count`, from user activity, and `distinct_user_count` and `unclassified_call_count`, from connector usage.